**I tried AI on my research a while back and formed a view of what it can't do. Why would a course revisit that?**

Because AI capabilities are advancing rapidly. The Claude Academy course AI Fluency for Scientists (beta) has a section on this, called "Find the edge of Claude's evolving capabilities." Its position is that real AI literacy requires you to stay adaptive, keep an experimental mindset, and learn to think bigger about what is possible. You leave that section with a first-hand sense of how far AI can go today, and with a more ambitious version of one of your own ideas.